# Code review: service account administration in the Anthropic Rust SDK

**Submitted change.** An admin tool written with the Anthropic Rust SDK should attach a service account to a workspace, detach it later, and finally retire the account. The author named the steps "create", "delete" and "delete", and looked for SDK methods with those names.

**Comment 1: attaching and detaching.** The accessor `client.organization().service_accounts().workspaces()` uses `add` and `remove`, not `create` and `delete`. A federation rule's workspaces and a workspace's members use the same two names. Here, `add(WorkspaceAddParams)` sends `POST /v1/organizations/service_accounts/{service_account_id}/workspaces` and returns `ServiceAccountWorkspaceMember`. `remove(WorkspaceRemoveParams)` sends `DELETE /v1/organizations/service_accounts/{service_account_id}/workspaces/{workspace_id}` and returns `WorkspaceRemoveResponse`. To confirm the result, `list(WorkspaceListParams)` sends `GET` to the path that `add` uses and returns `Page<ServiceAccountWorkspaceMember>`.

**Comment 2: retiring the account.** Service accounts have no `delete`, and neither do federation rules or workspaces. All three offer `archive`, which returns the resource itself. For this tool, `archive(ServiceAccountArchiveParams)` sends `POST /v1/organizations/service_accounts/{service_account_id}/archive` and returns `ServiceAccount`. Invites do use `delete`, and organization users and workspace members use `remove`; both send `DELETE`.

```rust
client.organization().service_accounts().workspaces().add(add_params).await;
client.organization().service_accounts().workspaces().remove(remove_params).await;
client.organization().service_accounts().archive(archive_params).await;
```

**Comment 3: the remaining calls.** On `client.organization().service_accounts()`, `create(ServiceAccountCreateParams)` is `POST /v1/organizations/service_accounts` and `list(ServiceAccountListParams)` is `GET` on that path. `retrieve(ServiceAccountRetrieveParams)` is `GET /v1/organizations/service_accounts/{service_account_id}`, and `update(ServiceAccountUpdateParams)` is `POST` to that ID path. Expect `Page<ServiceAccount>` from `list` and `ServiceAccount` from the others.